A stale `session → pod-IP` entry stays in Redis when an agent pod is removed with `kubectl delete pod`, and it remains until the session's next request fails with a 502. The Kubernetes tier of the Claude Agent SDK hosting cookbook avoids this by ending sessions through its gateway, which clears the mapping. Only the tenant that owns the session may do so, presenting its bearer token on a request of this shape:

```
DELETE /sessions/{session_id}
```